A university student wants to make a first open-source contribution to the Anthropic SDK for Ruby. He has a fresh clone of anthropics/anthropic-sdk-ruby on his laptop and does not know which Ruby to use or how to get the dependencies in place.

The repository answers the first question with a file named `.ruby-version`, which specifies the Ruby version to install. According to CONTRIBUTING.md, this file should work with either of two version managers: rbenv, or asdf together with its ruby plugin. He follows the instructions of whichever manager he prefers to install that version.

With Ruby ready, one script sets up the repository:

```bash
$ ./scripts/bootstrap
```

Running it installs all the required dependencies.